Payments of USD 400 to USD 599 place a payee in a near-threshold table for the accountant to review, with a note to check that no further payments were overlooked. At or above USD 600 for services, the contractor is counted as needing a 1099-NEC form. Both groups are tallied in bullet counts, next to the total number of contractors paid and the number lacking a W-9 form, where the January 31 filing deadline is noted. These thresholds are the ones used by tax-season-organizer, a skill in Anthropic's Small Business plugin.